Marathon weekend has begun, and Claude is partway through long runs that assign volunteers to water stations. The race organizer's developer spots a clumsy sentence in the instructions but plans to wait until everything finishes, afraid of altering work in progress.

Waiting is unnecessary with Claude Managed Agents (beta). The instructions live in an agent, a persisted config with immutable versions. Each update that actually changes the agent, made with `POST /v1/agents/{id}`, produces a new version and leaves the earlier ones as they were. A session, one run of the agent, pins its version at creation time.

The assignments already under way therefore keep the old wording to the end. Sessions created afterwards get the latest version, unless they pin another with `{type: "agent", id, version}`. One exception concerns the method: an agent managed with `ant apply` is changed by editing its file and re-running that command.